A developer in Lisbon sells a wedding-speech helper in euros. She reads Claude Sonnet 5.6's output rate of "$10 / MTok" as a price per thousand tokens and concludes that the product cannot break even.

She is off by a factor of a thousand. MTok stands for million tokens, so a rate of $5 / MTok means $5 for every million tokens, and $10 / MTok means $10 for every million. A month with 200,000 output tokens on Claude Sonnet 5.6 costs $2 for output.

Her euro margin needs one more step: every price on Anthropic's Claude Platform pricing page is in USD, so she has to convert it herself. When she revisits the numbers later, the place to check is the Claude pricing page at claude.com/pricing, which carries the most current pricing.